**Slack connector for Claude: read tools and message sending**

The Slack connector, which connects Claude to Slack, includes four tools that fall outside its search and canvas groups. Three of them are read tools:

- `slack_read_channel`
- `slack_read_thread`
- `slack_read_user_profile`

The fourth, `slack_send_message`, is the tool for sending messages. Added to the four search tools and three canvas tools, these complete the 11 tools shown in the connector's Claude marketplace listing.